The marketplace listing for Product Tracking Skills, a Claude plugin for product analytics instrumentation, suggests trying natural-language prompts. Its examples are "model this product for tracking", "audit our current analytics", "design a tracking plan for our app", "generate Segment implementation code from our tracking plan" and "what tracking does this new feature need?"